Kenji, a data analyst, spends whole afternoons in one Claude Code session cleaning spreadsheets and writing scripts. He would like some ongoing sense of how the conversation's working space is holding up, displayed where he is already looking as he types.

The `token-weather` mod gives him that. It lives in the `claude-code/mods/` folder of the anthropics/claude-code-playground repository, and it draws a live forecast of the context window above the prompt. This is possible because mods are plugins with a hooks module that can draw their own UI, and a line above the prompt is one such element. Kenji can start a session with it from inside the mods folder:

```bash
claude --plugin-dir ./token-weather
```

He needs Claude Code 2.1.287 or later. Like the repository's other Claude Code setups, `token-weather` is a personal setup shared as-is rather than a recommendation.